Before saving anything, the backend of a pet-adoption chat runs every string through a cleanup helper that lowercases text and strips punctuation. Since refused requests began going to a second Claude model, every such retry has failed:

```text
fallback_credit_token: invalid or malformed
```

The helper is rewriting the credit token. That token is issued by fallback credit, a Claude Platform beta turned on with the `fallback-credit-2026-07-01` header, and it lets a refused request be retried on another model without paying to cache the conversation again. It has to go back unmodified. A token that was changed or cut off produces this 400 `invalid_request_error`.

Exempt the token from the cleanup step and pass it to the retry exactly as the refusal delivered it. For a request whose original token value is already lost, retry without the token.